**One of our team members has something called `auto_raise` on their spend limit. What is it, and is the higher cap permanent?**

It's temporary. `auto_raise` is a read-only field on limits returned by the Claude API's beta endpoint `GET /v1/organizations/spend_limits`. It describes an automatic raise, which is set when a member's spend-limit increase request is approved automatically. Only a Claude Enterprise member's per-user limit can have one; a limit with no raise shows `null`.

```json
{
  "expires_at": "2019-12-27T18:11:19.117Z",
  "reverts_to": { "amount": "50000", "type": "amount" },
  "spend_limit_increase_request_id": "spend_limit_increase_request_id"
}
```

Anthropic reverts the limit some time after `expires_at`, so don't count on the change landing at that exact moment. Setting the limit to a different amount before the revert ends the raise, and the limit is then not reverted.